Bun is the prerequisite listed for the Discord plugin for Claude Code. The plugin links a Discord bot to Claude Code through an MCP server, and that server runs on Bun, so Bun has to be present on the machine. It can be installed with this command:

```sh
curl -fsSL https://bun.sh/install | bash
```